**Q: Our lab has subscribed to Wiley journals for years, so I figure Scholar Gateway in Claude is already included. Anything else we need?**

Yes, you need an upgrade. Scholar Gateway is Wiley's Beta connector that gives Claude authenticated access to snippets of research papers, and an existing journal subscription doesn't cover it indefinitely. Existing subscribers to Wiley journals need to upgrade their subscription following a trial period to allow AI access.

People with no Wiley subscription take a different route: they need to subscribe, subject to a trial period. Either way, a Wiley subscription is the requirement for using the integration in Claude. Wiley's MCP Server Documentation has more details on getting access.